Waiting at an airport in another country, researcher Amira uses her phone to direct a Claude task that browses a trade association's website. Her office computer is back home with the desktop app running. She wonders whether the site will see the visit as coming from her phone, from a remote server, or from somewhere else.

In Claude Cowork, browser traffic comes from the user's machine, where the Claude Desktop app runs. To site operators, it looks like traffic from that device, even when the session is steered from web or mobile. The association's site therefore sees Amira's office computer, not the phone in her hand. If the task uses the built-in browser, the browser that is part of Claude Desktop, that app has to remain open and online while she steers from Claude Mobile.